An IT technician carries a settings file for Anthropic Sandbox Runtime (srt) over to a Windows machine. It holds an exact-path entry with an asterisk and a wildcard rule pointing at a network share, and he wants to know how each will be treated.

The first entry looks like this:

```json
{ "path": "/work/*.env", "literal": true }
```

The `"literal": true` mark means the entry is a name and never a pattern. On Windows, `*` and `?` cannot be part of a name, so srt skips a marked path that holds either one.

The share rule is a UNC pattern. srt normally reads a wildcard entry also as the path it spells when that path exists, but on Windows it reads a UNC pattern as a pattern only, because finding out what exists would mean asking the share.